`transparent_tcp_policy_denied` is the reason that NVIDIA OpenShell 0.1.2's sandbox supervisor logged, under the docker driver, when a sandbox tried a connection that no rule allowed. Anthropic's claude-quickstarts openshell-policy project ran `curl https://example.com/` from a sandbox and got an immediate refusal:

```
curl: (7) Failed to connect to example.com port 443
NET:OPEN [MED] DENIED … [reason:transparent_tcp_policy_denied]
```

The first line is curl's and the second is the supervisor's. OpenShell's logging docs describe something else: the HTTP CONNECT proxy answering with an HTTP error (403) and a JSON body. Agents therefore received no structured reason.